A site reliability engineer tries to remove an obsolete bundle of Claude instructions from his Terraform setup, and Terraform refuses to destroy it.

The cause is `deletion_protection`, a Boolean argument of the `anthropic_skill` resource in the Anthropic Terraform provider (public beta). The resource manages a Claude skill, a directory of files with a `SKILL.md` at its root. `deletion_protection` defaults to `true`, and while it is `true` Terraform refuses to destroy or replace the skill, since either action deletes it and every published version.

Removal takes two steps. He first sets the argument to `false` and applies that change:

```terraform
resource "anthropic_skill" "example_skill" {
  deletion_protection = false

  # existing file blocks stay as they are
}
```

After that apply, the destroy or the replacement can go ahead. The same order holds for changes that force a replacement, such as a new `display_name`.